Why would a five-word follow-up question cost so much? That is what puzzles the maintainer of a fantasy football helper, where Claude looks up player news online. A user's first message sets off several lookups, and the short reply "and what about his backup?" then registers a large input count.

The cause is how the web search tool on the Claude API treats its results. Search results count as input tokens in two situations: while Claude continues searching inside one turn, and again in later turns of the conversation. The player news found earlier is therefore counted as input on the follow-up. To forecast spend, the maintainer should count those result tokens across the whole conversation and add the search fee of $10 USD per 1,000 searches, which is charged in addition to token usage.